Plugins use sites in members' chats, and an organization setting lets members save their own API keys for those sites. The Claude Compliance API reports a change to it as `member_chat_api_keys_enabled`, in the `updates` of a `ClaudeOrganizationSettingsUpdated` activity from `GET /v1/compliance/activities`. Whether plugins can make the web requests that they list is a separate control, labeled "Allow plugin-listed web requests". A change to that control is reported in the same way, with the type `plugin_listed_web_requests_enabled`.